**After the final detach: what state is your bucket in?**

No workspace uses the bucket any more, yet it can't be dismantled. An organization on Enterprise Frontier Safeguards (EFS, in beta) has to preserve its Amazon S3 bucket, along with Anthropic's access, up to the point where the delete of the External Storage, the record Anthropic holds for the bucket, has completed. An organization unable to perform that delete consults its Anthropic account team before cutting access. The Admin API reports this state as `draining`, and it persists until a new attach or that delete.